**Q: I've been writing range checks at the top of every `call` method in my Ruby MCP server. I assumed `minimum` and `maximum` in the schema were only hints for the client. Right?**

They do more than that. In the Model Context Protocol (MCP) Ruby SDK, constraints in a tool's `input_schema` become part of the schema that clients see, and the SDK also enforces them: it rejects a call that breaks them before your tool's code runs.

```ruby
input_schema(
  properties: {
    latitude: {
      type: "number",
      minimum: -90,
      maximum: 90,
      description: "Latitude of the location"
    }
  },
  required: ["latitude"]
)
```

With this declaration, a call with a latitude of -120 violates `minimum: -90` and never reaches `call`, so a hand-written check for that same range is redundant.